**Q: As I understand it, the agent toolset configs in Terraform's `anthropic_beta_agents` stop at `bash`, `edit`, `glob`, `grep`, `read` and `write`, with no web tools. Is that so?**

That list misses two tools. In the `anthropic_beta_agents` data source of the Anthropic Terraform provider (public beta), each entry of `items.tools.agent_toolset_20260401.configs` has eight read-only nested attributes, one per tool: `bash`, `edit`, `glob`, `grep`, `read`, `web_fetch`, `web_search` and `write`. The two with "web" in their names, `web_fetch` and `web_search`, sit at the same level as the other six. All eight are of type Attributes, and `configs` itself is an Attributes List. The path for web search, for example, is `items.tools.agent_toolset_20260401.configs.web_search`.